The owner of a bike repair shop has three things to check: how sales are trending, what reviewers think, and what the shop across town is up to. When he reads them separately, he never sees how one affects another.

Anthropic's Small Business plugin includes a skill called marketing-monday, described as the growth twin of the Monday brief. It chains two other skills and adds a third part. First comes `growth-pulse`, which answers whether the growth engine is working. Next is `review-reputation`, which covers what customers are saying. Last is a web-native competitor scan, meaning it runs on public web research. All three parts feed a single brief. The skill states outright that the result "is not three reports stapled together," and it tells Claude to read the inputs together and find where they explain each other.